Anyone auditing a codebase for models that retire soon should search for both `claude-opus-4-5` and `claude-opus-4-5-20251101`, since the alias and the full ID refer to the same deprecated model, Claude Opus 4.5. It retires on Jan 22, 2027 across Microsoft Foundry, Claude Models on Google Cloud (Anthropic managed), Claude Platform on AWS and the Claude API. Deployments on Amazon Bedrock or Google-managed Google Cloud follow whatever schedule those platforms set.